Blue and orange make the recommended primary color pair for charts, and a scheme resting only on red and green is to be avoided. The figure offered in support is that 8% of men are red-green colorblind. That number and the recommendation are claims of the data-visualization skill, which Anthropic publishes within the Data Analyst plugin in its anthropics/knowledge-work-plugins repository.